On a history-lesson site, answers stream onto the page as Claude writes them. A teacher reports that one answer about a medieval siege ended with the request declined, although the site has two unused backup models configured.

This is a known limit of client-side fallback, the beta Claude SDK middleware that retries refused requests on models the developer lists. To continue a stream on a fallback model, the middleware needs a credit token, and some refusals come without one. In that case the stream ends in the refusal even though fallback models remain.

The developer has two fixes. One is to send the same request again without streaming. The other is to handle the refusal in the site's own code, for example by showing the teacher a message. The exact cases differ by SDK, so the developer should check the rules for the language the site uses.